# Worked example: what Create Plugin returns for a `review-pr` Plugin

An administrator at a Claude Enterprise organization uploads a Plugin through the Claude Plugins API. (The API is unavailable to Claude Platform organizations and to organizations with HIPAA readiness enabled.) She sends a `multipart/form-data` request to `POST /v1/organizations/plugins` with her files as `files[]` parts and skips the optional `marketplace_id` and `release_notes`. That single call creates both the organization-owned Plugin and its first version.

Her request has no field for the name. The manifest supplies `name`, along with `display_name`, `description`, and `manifest_version`. Hers is `review-pr`, which meets the rule of lowercase letters, digits, and hyphens within 64 characters.

An excerpt of the returned Plugin object, with illustrative values and the `id` and other fields left out:

```json
{
  "type": "plugin",
  "name": "review-pr",
  "components": [
    {"type": "skill", "name": "review-pr", "description": "Reviews pull requests"},
    {"type": "mcp_server", "name": "tracker", "description": null}
  ],
  "content_scan": {"status": "processing", "assessment": null, "reason": null}
}
```

`components` lists what the served version contains, and it is null when not enumerated. The possible types are `agent`, `cli`, `command`, `hook`, `mcp_server`, and `skill`. The second entry's `name` is the MCP server's key in the manifest. Its null `description` is expected, because MCP servers, hooks, and CLIs always have one.

The `assessment` is null because a verdict is set only once `status` is `completed`. At that point it reads `pass`, `warn`, `fail`, or `unknown`, and a `warn` may be a `fail` that was allowed in claude.ai. A null `content_scan` would have meant that the version had not been scanned.